An equity analyst has a chart that must appear on the slide exactly as it was drawn from his financial model, and he asks how an agent working without PowerPoint should put it there. Two routes exist: a native pptx chart, built as a chart object inside the deck, or a picture of the chart. The pptx-author skill in Anthropic's financial-services repository, which creates .pptx files in headless managed-agent runs, prefers embedding a PNG rendered from the model over native pptx charts when fidelity matters. The preference is conditional on that need and is not a ban on native charts. For this analyst fidelity is the point, so the skill's preferred route is to render the chart as a PNG and embed it.